`STATES.md`, the Medicaid policy scrape checklist of the `anthropics/healthcare` fraud-detection skill, shows that many programs have no standalone laboratory document. Utah, Montana, Vermont and the District of Columbia have no standalone Lab manual, New Mexico has no standalone Lab rule, and Nebraska has no standalone Lab chapter. In two states the checklist says where lab policy is found instead: South Carolina places it inside the Physicians manual, and Oregon inside OAR Division 130 Medical-Surgical.